# Host Rules for Self-Hosted Memory and What Lies Behind Them

When Claude Managed Agents (beta on the Claude API) runs on a self-hosted environment, your worker downloads each memory store into the sandbox as files. Most host rules follow from how the worker treats those files.

**Windows is not supported.** The worker requires `O_NOFOLLOW` when it opens memory files, so the host needs a POSIX filesystem.

**Case-sensitive filesystems are recommended.** Anthropic advises them so that two memory paths differing only in case do not collide. A Mac is exposed to such collisions, because its volumes ignore case by default.

**The standard preparation command is skipped on macOS.** On other hosts you run it before starting the worker:

```bash
sudo mkdir -p /mnt/memory && sudo chown "$USER" /mnt/memory
```

A Mac's root volume is read-only, which leaves `mkdir` unable to create `/mnt`. Macs follow a separate setup.

**A store's path must be vacant.** Each store has a `mount_path` (`mountPath` in Java and PHP, `MountPath` in C# and Go), such as `/mnt/memory/user-preferences`. The worker creates that directory when it claims a session and removes it when it finishes with the session. Finding anything there already, even an empty directory, makes it fail the work item, the piece of work it claimed for that session.

**Per-session sandboxes need no bind mount for memory.** In the sandbox-per-session pattern, where every session gets its own sandbox, the image must contain a writable `/mnt/memory`. Mapping the memory directories to the host is unnecessary, because the store keeps the lasting copy of every memory.